Claude Cowork may respond to the initial prompt with questions before it builds anything. Claude might ask what to focus on or how to structure the output, and the user's answers help it deliver a more finished result. Once it gets going, Claude lists the steps it will take and marks each one done as it works through the task.